Volunteers at a food bank are adding Claude Haiku 5.5 (`claude-haiku-5-5`) to the tool that sorts donation offers arriving by email. Their only developer works evenings, has no colleague to consult, and has a question about Claude that several hours of web searching didn't settle. Her plan so far is to post it on a general programming board and wait.

Anthropic points people with questions about Claude to two places. One is its support team, reached at https://support.claude.com/. The other is the Discord community, at https://www.anthropic.com/discord.

Either address is open to her question. She can write it up once, stating the model ID, what the donation tool sends to the Claude API and what she expected to happen, and then take it to the support team or post it in the Discord community.